**Clicking inside a cross-origin iframe**

A button inside a cross-origin iframe frequently has no useful node in the accessibility tree, so there may be no element reference to pass. The same holds for heavily virtualized lists, embedded video, remote-desktop surfaces and canvas-rendered interfaces. With the browser use tool (`browser_toolset_20260801`), a supported Claude model like `claude-opus-5-5` looks at `screenshot` and `zoom` images and sends `x` and `y` viewport pixels, and your executor works out the frame under that point. This fallback style is the coordinate target, `CoordinateTarget`.